Priya is building a Claude Code plugin for her team's data pipeline. Her colleagues keep asking how to turn it on and which options to pick, and she would rather have them answer a few prompts than hand-write a configuration file.

Anthropic's claude-plugins-official GitHub repository has a model she can copy. Its plugin-dev toolkit contains a skill called plugin-settings, which covers configuration kept in `.claude/plugin-name.local.md` files. Among that skill's examples is a slash command, `create-settings-command.md`, titled "Create Plugin Settings". The command helps a user create a `.claude/my-plugin.local.md` settings file from the preferences they choose.

The name `my-plugin` is only the example's placeholder. When Priya adapts the command, she puts her own plugin's name in that path.